Weekly reports at a school-supplies distributor show more agent turns than staff remember starting. The purchasing agent often goes idle while it waits on the application, and the report simply counts turn spans in the trace.

That count measures something different from turns. In a Claude Managed Agents session with async tools (beta, header `managed-agents-2026-04-01`), an OpenTelemetry turn span, the timed trace record of the agent's work, covers one period of `running`. A turn that goes idle at `requires_action` therefore has more than one turn span.

Take a single order: the agent works, goes idle at `requires_action`, and later resumes `running`. That's one turn with two periods of `running`, and so two turn spans. The report should label the figure as periods of `running`. It should also treat one span's duration as only part of any turn that went idle this way.